An email-drafting feature keeps returning headers and bulleted lists, and its system prompt happens to be laid out the same way. Rewriting those instructions as plain paragraphs can lower the amount of Markdown that comes back, because Claude might take formatting cues from the prompt. The technique is known as matching your prompt style to the output you want, and it applies to current Claude models such as Claude Opus 5.6.